Every night a furniture retailer rewrites thousands of product descriptions by looping over single requests to Claude on Google Cloud Vertex AI. The developer also maintains a hand-edited list of model names. She looks for a bulk endpoint and a model listing endpoint to replace both workarounds.

Message Batches and the Models API are the endpoints she wants, but Vertex AI supports neither. They are generally available only on the first-party Claude API and on Claude Platform on AWS, which Anthropic operates. Amazon Bedrock and Microsoft Foundry lack them too, so switching to either of those would not help.

Two other features share the same two-platform footprint. The `inference_geo` setting for data residency is generally available on the Claude API and Claude Platform on AWS, and the server-side advisor tool is in beta on those two. To get batches, the retailer moves the nightly job to one of them.